Halfway through writing a timer that refreshes credentials in the background, the developer of a guitar practice app wonders whether a session will break when someone plays past the token's expiry.

The timer is unnecessary. With App Attest in Claude for Foundation Models, the beta Swift package for Apple's Foundation Models framework on the OS 27 betas, the package runs the whole exchange itself. The first time the app uses Claude on a device, it requests a challenge from Anthropic, attests the device with Apple's `DCAppAttestService`, and trades the verified attestation for an access token. As tokens expire, the package requests new ones.

There is no attestation code to write. In Swift, the app supplies the client ID of its Claude Console app integration:

```swift
ClaudeLanguageModel(name: .sonnet5, auth: .appAttest(clientID: "clid_..."))
```

The flow needs a physical device; the Simulator can't perform it.